Lena, a data analyst, closes a Claude Code session halfway through cleaning a dataset and later wants it to carry on in the background. In the past, she ended up with a duplicate session she hadn't noticed, and she lost track of which one held the real work.

The command she uses is:

```
claude --resume <session-id> --bg
```

Claude Code 2.1.257 changed what it does. When nothing is running that session, the command continues it under its own ID, instead of silently starting a copy as it did before. A copy can still be made, but it is now announced, so it no longer appears without notice. Because Lena's session is not running anywhere when she resumes it, the background work continues under the same session ID she passed.